Product information, user guidance and feedback are three example user intent categories, labels for what a customer wants, for routing support tickets with Claude. Their example subcategories are:

- **Product information:** feature inquiries, product compatibility questions, pricing information, availability inquiries
- **User guidance:** how-to questions, feature usage assistance, best practices advice, troubleshooting guidance
- **Feedback:** bug reports, feature requests, general feedback or suggestions, complaints

These lists are illustrations of how categories and subcategories can be laid out.